Midway through configuring Claude Enterprise for a property management company, Ingrid has two kinds of questions. One is about how her own organization is set up, and the other is simply which steps to follow for a setting. For questions about her own setup, she can ask the account advisor, an AI assistant found in organization settings, if her organization has it. Step-by-step setup is covered in help center articles. The Claude Academy course "Deploying Claude Enterprise with Confidence" concentrates on judgment and not on mechanics, so each of its lessons links out to those articles. Ingrid should check organization settings for the account advisor and use the help center articles for the procedures.